**I'm reviewing the setup file that Connect storage just gave me for a replacement EFS bucket, and the roles have fixed names. It came from the Claude Console, so it's safe to deploy?**

Hold off: don't run that file, and contact your Anthropic account team. In Enterprise Frontier Safeguards (EFS, in beta) customer-owned storage on Amazon S3, a fixed role name looks like `anthropic-efs-ingest`, as opposed to names that begin with `anthropic-efs-<RoleDigest>-`. Anthropic rejects new buckets whose roles have fixed names, and such buckets can't receive Transcripts and Safety Cases. The instruction holds even though the **Connect storage** dialog supplied the file.